Screenshot naming in the Canopy build plan, a specification in Anthropic's archived riv2025-long-horizon-coding-agent-demo repository, follows the pattern `screenshots/issue-$ISSUE_NUMBER/<name>-<hash>.png`. Files are grouped by issue in that folder. The name is a descriptive kebab-case label (lowercase words joined by hyphens) saying what the image shows, and a short unique hash follows it. The plan suggests generating the hash with `$(date +%s | tail -c 7)` or something similar. One of its examples is `screenshots/issue-87/homepage-initial-a1b2c3.png`.